At an airline gate, staff use a rebooking helper while a passenger stands at the counter. The reply from the Claude API streams onto the screen as it is written, but it opens with fare rules and connection details. The flight to offer appears in the last line.

Claude writes output tokens one at a time, so their order decides when the reply becomes useful. When specifying the output shape, put what the user acts on first:

```
Line 1: the flight to offer and its departure time.
Line 2: one backup flight.
Then: fare notes, if any apply.
```

With this order the earliest tokens carry the recommendation, and staff can start talking to the passenger while the notes are still arriving. An example reply in the prompt makes the shape clearer. Any shape can cut content the task needs, so check the reordered replies on the eval, the helper's quality test set.